**How the `/customer-research` skill ranks evidence**

The `/customer-research` skill belongs to Anthropic's customer-support plugin in the knowledge-work-plugins repository. It directs Claude to research a customer question across several kinds of material, and it sorts that material into five tiers, each with a confidence rating.

Tier 1 holds official internal docs, the knowledge base and policies. It is rated High and is trusted unless clearly outdated, so Claude is told to check dates. Tier 2 holds CRM records, support tickets and meeting notes, rated Medium-High because they may be subjective or incomplete. Chat, email and calendar notes form Tier 3, rated Medium: they are informal and may be out of context or speculative. The web, forums and third-party docs form Tier 4, rated Low-Medium, since they may not reflect the team's specific situation. Tier 5 consists of inference, analogies and best practices. It is rated Low and must be clearly flagged as inference, not fact.

The finished answer gets a confidence level of its own. High Confidence describes an answer confirmed by official documentation or an authoritative source, corroborated by multiple sources, and current. Medium Confidence fits an answer found in chat or email but not in official docs, one resting on a single uncorroborated source, or one that may be slightly outdated but is likely still valid. A Medium answer comes with a recommendation to confirm with a team or person.

Dates matter at the top tier, and the skill's knowledge base hygiene practices address them: date-stamp all entries, flag entries that reference specific product versions or features, review and update entries quarterly, and archive those that are no longer relevant. Entries are also tagged by topic, product area and customer segment so that they can be found in searches.